**Protected-resource metadata advertised only in a `401`**

Some connectors (remote MCP servers) put no protected-resource metadata at a well-known path and give its address only in a header of their `401` response. The Claude Office add-ins on a third-party platform set two conditions for this. The address must be on the MCP server's own origin, because one on any other origin is ignored. The server must also expose the header through CORS:

```
Access-Control-Expose-Headers: WWW-Authenticate
```